Claude Opus 5.6 supports async tools, which let a Messages API conversation proceed while a slow tool call is still running, on six platforms. They are the Claude API, Claude Models on Google Cloud (Anthropic managed), Claude Models on Google Cloud (Google managed), Microsoft Foundry (hosted on Anthropic), Claude Platform on AWS, and Amazon Bedrock (bedrock-runtime). The last works through InvokeModel only, not Converse, and not in AWS GovCloud. The model isn't listed for Amazon Bedrock or Microsoft Foundry (hosted on Azure).